A student teacher hands out an old letter and watches struggling readers stare at it, unsure what to notice first. She wants a structure for their notes that doesn't give the analysis away. The social studies reference of Anthropic's `k12-lesson-differentiation` skill accepts guided annotation frames as below-level scaffolds and names two. SOAPS stands for Source, Occasion, Audience, Purpose, Subject. HAPP stands for Historical context, Audience, Purpose, Point of view. The condition is that a frame be pre-structured with prompts, not pre-filled answers. On her worksheet, the Audience box would carry a prompt while the student decides who the letter was written for. Rule R4 sets this limit so that the disciplinary thinking stays with the student rather than being performed by the frame.